**Decision guide: matching a question to a tool on Cotality's MCP server**

Cotality offers its property intelligence in Claude through an MCP server made up of named tools. The company's listing suggests three things that can be done with it, and each suggestion lines up with particular tool names.

**If the question is about a specific address,** it falls under Cotality's example of looking up ownership and property characteristics. The tool named for characteristics is `pd-get_property_characteristics`. When the matter is what the property is worth, the matching name is `pv-get_property_value`.

**If the question is about climate exposure across many properties,** Cotality's example is pulling climate risk scores for a portfolio. The relevant name is `at-get_property_climate_risk`. It is one of three tools that begin with `at-`, and its two neighbors are `at-get_property_analytics` and `at-get_property_roof_age`.

**If the question is about a whole market,** Cotality's example is checking home price trends and forecasts for a given market. Five tools begin with `pr-`, and the choice among them follows the subject:

- A home price index is the subject of `pr-get_home_price_index`.
- A forecast of that index is the subject of `pr-get_home_price_index_forecast`.
- Listings point to `pr-get_listing_trends`.
- General market movement points to `pr-get_market_trends`.
- Rentals point to `pr-get_rental_trends`.

A lender who asks where home prices in one market are heading would look to the forecast tool, while a question about one house's value belongs with the `pv-` tool.